**Which property on a Claude Platform user profile tells me it's been linked?**

I retrieved the profile and looked everywhere for some kind of linked flag. Am I missing it?

You aren't missing anything, because no such field exists. A user profile, the record that separates one end customer's traffic from everyone else's, doesn't report whether it has been connected to that customer's Anthropic organization. The end customer is the one who can see it: in Anthropic's Verification Portal, the linked profile appears under **Linked accounts**. If what you actually need to know is whether a program applies to the customer, retrieve the user profile and read its `programs` field, which reports program status.